# Four terms for builders of Claude Fable 5.2 agents

**Silent step.** A tool-calling step that leaves the user nothing to read. Two things must both be missing: a `text` block, and a `thinking` block that contains text. A harness (the code that drives the agent loop) can tally consecutive silent steps from Claude Fable 5.2, but the tally is meaningful only when `display` is `"updates"` (beta, `thinking-display-updates-2026-08-18` header) or `"summarized"`. Under `"omitted"`, no `thinking` block has any text.

**Turn-scoped system message.** The form in which a harness sends Claude Fable 5.2 a progress reminder during a long turn, on platforms that support mid-conversation system messages. It is marked `clear_at: "next_user_message"` and is in beta behind the `mid-conversation-system-clear-at-2026-08-21` header. Despite the name of the setting, the harness must not strip the message from history. Each reminder stays in `messages` exactly as sent, since removing or rewording it alters an earlier turn and the thinking blocks after it become invalid.

**Planner and orchestrator.** A role in which Claude Fable 5.2 directs work carried out by other models. Early testers reported good results with it, and handing off work that runs well in parallel can finish a job sooner. Subagents can also be a large part of a session's cost, which makes their default model worth checking.

**Subagent tool description.** The text that tells the model what its delegation tool does. When it is rewritten because Claude Fable 5.2 starts more subagents than tasks need, the new text has three jobs: state what a subagent adds to the session's cost, separate the cases where delegation pays off from those where it doesn't, and explain how to brief a subagent that the model starts. Fit the wording to your own requirements, including the point at which it tells the model to delegate.